**I added a partner to our Allowed organizations list, but our managed Macs with `forceLoginOrgUUID` still reject them in Claude Desktop. Which setting wins?**

The key wins. When a device has `forceLoginOrgUUID` in its managed profile, Claude Desktop applies the key's value in place of both the **Block other accounts after a member signs in** switch and the **Allowed organizations** list from the Enterprise Admin Console. To permit several organizations there, give the key a JSON array as one string, such as `["ID-1","ID-2"]`.

Watch for a second case too. If a device's managed profile restricts the deployment mode, the switch and the list have no effect on that device, so put `forceLoginOrgUUID` in that profile to limit sign-in.